A graduate student who has built a small tool to help rural clinics wants to know which funders back individual technologists rather than only established charities. One organization that does both is Brian Impact Foundation, a nonprofit focused on using technology to solve social problems. It gives money in two ways: it awards grants to nonprofit organizations, and it supports individual innovators through fellowships. The student's interest would fall under the second route. Anthropic's customer case study on the foundation lists it as a small organization in the Asia Pacific region that uses the Claude Platform, and describes how it used Claude to find fellowship candidates and review their applications.